A video-game localization tool bills each studio for its Claude API usage, and its prompts keep some text cached for an hour and some for five minutes. The developer needs a formula for splitting the tokens.

For mixed-lifetime prompt caching, the API finds three positions:

- `A`: the token count at the last cache hit, or 0 with no hits.
- `B`: the count at the last 1-hour `cache_control` block after `A`, or `A` if none exists.
- `C`: the count at the last `cache_control` block.

The charge is cache read tokens for `A`, 1-hour write tokens for `B - A`, and 5-minute write tokens for `C - B`. A `B` or `C` beyond `A` is necessarily a miss.

With `A` = 6,000, `B` = 9,000 and `C` = 10,500, that is 6,000 read, 3,000 1-hour write and 1,500 5-minute write tokens. A hit on a 5-minute entry is ignored for `A` when a later 1-hour block misses.